**Q: My script approves spend limit increase requests through the Claude API with no human involved. Will those be recorded as `auto_approval`?**

They will not. An approval made by calling the Approve Spend Limit Increase Request endpoint comes back with this resolution:

```json
"resolution": {
  "type": "decision"
}
```

The `decision` variant covers every resolution other than automatic approval: an approve or deny call to the API, an admin's action in claude.ai, or an action by Anthropic. The `auto_approval` variant is reserved for requests approved automatically under the organization's auto-approval setting, which raises the member's per-user limit by a fixed amount for the rest of that period. That variant also includes `amount`, `currency` and `increase_amount`. While a request is still pending, `resolution` is `null`.